An architect is sketching a white-label chatbot platform for restaurant chains on self-hosted Claude Managed Agents. The draft has one server shared by many tenants, a home-built authorization service, and model calls routed through a gateway. Daily flagging of risky agent sessions is also on the wish list.

That flagging is risk detection, and the draft conflicts with it in three places. The feature is unavailable when you use your own authorization service. It is also unavailable on a server set up for several tenants, as it is on one set to reject calls that have no workspace.

The gateway conflict is harder to spot. With `inference.provider` set to `gateway`, the **Risk detection** page still shows up, but each check fails right away. To keep the feature, the design has to avoid all of these configurations.